`CLAUDE_CODE_DISABLE_BEDROCK_CONTENT_TYPE_GUARD=1` suppresses the check in which Claude Code rejects an Amazon Bedrock streaming response whose content-type isn't `application/vnd.amazon.eventstream`. It is meant for the period while the gateway that alters the response is being fixed. The variable hides the error without curing it. Claude Code won't decode a binary body under a rewritten header, so the affected requests fall back to a slower non-streaming path.